**Q: Our embedded Zoom meeting has no gallery view and no virtual background. A teammate mentioned server headers. What do headers have to do with it?**

Your teammate is pointing at SharedArrayBuffer. In the Zoom Meeting SDK for Web, SharedArrayBuffer is required for 720p video, gallery view and virtual background, according to the Meeting SDK web reference in the partner-built Zoom plugin for Claude. Check whether it is available:

```javascript
const sabAvailable = typeof SharedArrayBuffer === 'function';
```

If the result is false, enable the COOP/COEP headers (Cross-Origin-Opener-Policy and Cross-Origin-Embedder-Policy) on your server with these values:

```
Cross-Origin-Opener-Policy: same-origin
Cross-Origin-Embedder-Policy: require-corp
```

The reference also recommends configuring these headers for optimal performance.